The chief executive of a litigation software firm asks his team whether their submitted integration will be included out of the box for users of Anthropic's legal plugins, or whether each user will have to set it up.

That depends on testing. According to CONNECTORS.md in the anthropics/claude-for-legal repository, the Claude for Legal maintainers test a submitted connector, an MCP server that exposes an outside system to Claude, against the plugin workflows before merging. Two checks decide where it lands: retrieval quality and injection resistance.

Connectors that pass these checks go in the plugin's default `.mcp.json`, the file that lists the connectors shipped with that plugin. The others get documented in the plugin README for users to add themselves. His team's accurate answer is that a submission doesn't guarantee default placement; passing the checks is the condition.